While auditing an old invoice-sorting script, a contractor finds prompt lengths tuned for Claude Opus 4.1 and a fallback to Claude Opus 4.5. The script calls the Claude API, and a sister deployment runs on Google Cloud. He needs to know whether either model is still a sound target.

On the Claude API and the other Anthropic-operated platforms, Claude Opus 4.1 is retired and Claude Opus 4.5 is deprecated. Both still have a listed prompt caching minimum, the shortest prompt that can be cached: 1,024 tokens for Claude Opus 4.1 and 4,096 for Claude Opus 4.5. Those statuses don't carry over everywhere, because Claude Models on Google Cloud (Google managed) and Amazon Bedrock set their own retirement schedules. He should plan a newer model for the Claude API script and check the provider's schedule for a Google-managed deployment.